The characters `<` and `>` need attention whenever a real background tool, such as an actual test run, produces text for Claude. An async tool loop, which runs slow tools in the background and reports back through the Claude Messages API, should treat that text as untrusted. The step to apply is escaping the angle brackets, and it comes before the text is placed in the `content` of a `tool_result` block.